**Warm-up request has tool definitions, a system prompt and a dummy "hi" message. Which one gets the cache marker?**

In a Claude API `max_tokens: 0` pre-warm, put `cache_control` on the last block that the real request will share. That means the system prompt or the tool definitions. Tools render before the system prompt, so in your case a marker on the last system block caches both:

```json
"system": [
  {"type": "text", "text": "<large shared prompt>", "cache_control": {"type": "ephemeral"}}
]
```

Leave "hi" unmarked. It's a placeholder, which can be any non-whitespace string, and it's read during prefill but never answered. Avoid top-level automatic caching for this call too, since it would key the cache to the placeholder, which real requests don't share.